**No ingress rules in the manual flow, and the 503s that can follow**

Because the manual install of a Claude Platform MCP tunnel (research preview) pushes no ingress rules, cloudflared has to be told in `docker-compose.yaml` where requests go. When all traffic comes back as 503, check the `command:` line of the `cloudflared` service. It should read `tunnel --no-autoupdate run --url http://localhost:8080` in full. One known cause of that failure is a command that has lost its `--url http://localhost:8080` flag.